`bedrock-mantle` is the only Amazon Bedrock endpoint with the request that reports a model's `allowed_modes`, the retention modes checked during zero data retention (ZDR) setup for Claude models. The other endpoint, `bedrock-runtime`, has no such request. So when the check doesn't find a model, the reason might be that Amazon Bedrock offers it only on `bedrock-runtime`. The model may still be usable with ZDR. You find out by testing it after the account's retention mode is set to `none`.